**Q: TikTok call fails mid-analysis in the Small Business plugin's ad-manager skill. What's Claude supposed to do?**

Switch paths and carry on. The ad-manager skill in Anthropic's Small Business plugin instructs Claude that when a TikTok call or a Zapier action fails, it should not retry in a loop and should not stall. Claude is told to say that the path is not available, move to the CSV export path, and keep going. A related rule covers platforms that have no native connector, such as Google Ads: Claude is told never to call them directly. Those platforms run either through a Zapier connection that has been built for them or through a CSV file.